Choosing who would lead AI adoption came down, at one shingle manufacturer, to who was best equipped for it. The answer there was the company's Six Sigma black belts, a mostly quantitative group, who took on the role of AI and Six Sigma leads. Work with engineers and operators is carried out one plant after another by the AI Operations Task Force. CEO David Humphreys described this arrangement at TAMKO Building Products in an interview with Anthropic about the company's use of Claude.